Some Claude sessions at an advertising agency are people typing, and others run on their own. The agency's security lead wants to see both kinds, learn what they cover, and notice when something looks out of pattern. Island's Claude Compliance API integration gives security and compliance teams visibility into every Claude session, whether user-driven or autonomous. It covers conversation topics, the use of tools, models, and skills, and continuously enriched detection of sensitive-data exposure and policy violations, which serve posture assessment and anomaly detection.

The agency is on Claude Enterprise, where the Compliance API supplies conversation and session content; Claude Platform customers don't receive prompts or responses through it. She asks the Primary Owner, the one role that can do so, to enable the API at Organization settings > API. An access key is created, and the organization is connected to Island.